**Custom progress reports from a Claude Code background session**

To let a Claude Code background session describe its progress in its own wording, have it create its own file. A suitable location is `$CLAUDE_JOB_DIR/tmp`, where `CLAUDE_JOB_DIR` points to the session's `~/.claude/jobs/<id>` directory. Editing `state.json` doesn't last: anything written to `state`, `detail`, `tempo` or `needs`, by the session or by another program, is overwritten at the next update, and the files in that directory offer no stable interface. Background sessions belong to agent view, a research preview feature.